**A first pass on a launch post before reviewers see it**

A writer about to submit a launch post for formal review may want unsupported claims, missing attributions, and brand-guideline issues flagged in advance. The document is prose and not source code, yet Claude Code can take the job. Sending `review launch-post.md for unsupported claims, missing attributions, and brand-guideline issues and list anything I should fix before it goes to legal` asks for a list of things to fix. The Claude Code prompt library titles this example "Catch issues before formal review."